Joining Anthropic's record of a denial to the entry your own system holds is possible because Inference hooks (Claude Enterprise) put identifiers on each denial record. Denials are one of four things logged about the feature. The other three are configuration changes, circuit breaker trips, and requests that went ahead without inspection when no verdict could be obtained, which are logged only with enforcement on under **Allow the request**. A security team finds all four in the organization's Activity Feed.